**How to find three interface changes in Claude and Claude Code**

Claude's changelog on claude.com lists several updates that change what a user sees on screen. These steps show where each one appears and what it depends on.

**1. See the refreshed look on iOS.** Claude's mobile apps are getting a refreshed look, and Claude for iOS is the first to receive it. Check two things: the device must run iOS 26 or later, and the Claude app must be up to date. After that, do not search for a setting, because there is nothing to turn on. The rollout is gradual, so a device that meets both conditions may not show the new look right away. Chats, projects, and the user's plan stay the same.

**2. Look for the Plugins page.** On the Free, Pro, Max, and Ultra plans, Skills, Connectors, and Plugins no longer have separate tabs. One page, named Plugins, now replaces all three. A user on one of these four plans who used to open the Skills tab or the Connectors tab should go to the Plugins page instead.

**3. Ask Claude Code for a chart.** Claude Code has a new built-in mod called easel, which provides charts in two situations. A user can request a chart from Claude Code directly. Charts also appear under metrics results that come from MCP servers.